A Claude Code corporate launcher, the script named in `CLAUDE_CODE_PROCESS_WRAPPER` (v2.1.208 or later, ignored on Windows), must call other programs by absolute path. The launcher can start with a `PATH` that lacks the directories your shell profile adds, so a bare command name may not resolve. In this script, `/opt/corp/setup` stands for a helper program of your own, written out in full:

```bash
#!/bin/sh
/opt/corp/setup
exec "$@"
```